# Design Note: An Inventory Report for Claude Tag Domain Entries

**Purpose.** The report shows which domain entries (allow and block rules for requests) a Claude Tag Bundle holds, and lets an operator delete stale ones. It uses the Claude Tag API, which is in beta and limited to Claude Enterprise organizations.

**Reading.** The tool calls `GET /domains` under `https://api.anthropic.com/v1/organizations/claude_tag/bundles/{bundle_id}`. That list is paginated, so the tool reads every page. To refresh a single row, it calls `GET /domains/{domain_id}`. It never calls the two write endpoints, `POST /domains` (add) and `POST /domains/{domain_id}` (update).

**Columns.**

| Column | Response field | Notes |
| --- | --- | --- |
| Entry | `id` | Starts with `apr_` |
| Bundle | `bundle_id` | The Bundle's ID |
| Rule | `match`, `action` | What is selected, and allow or block |
| Condition | `match.condition` | Optional CEL text |
| Read-only | `read_only` | `true` for a read-only entry |
| Added, changed | `created_at`, `updated_at` | RFC 3339 |

`type` gets no column because its value is always `bundle_domain`.

**Conditions.** `match.condition` holds an extra condition on the request, written in Common Expression Language (CEL). The API can't set it, so the tool displays it and offers no editor. The test for "no condition" depends on the language: JSON gives `null`, Python and Rust give `None`, Ruby gives `nil`, Java gives `Optional.empty()` and Go gives `""`.

**Deleting.** `DELETE /domains/{domain_id}` returns the deleted entry's ID in `bundle_domain_id`, and the tool logs that value. A Java build reads `bundleDomainId`, a PHP build reads `bundleDomainID`, and C# or Go builds read `BundleDomainID`.